**Questions and answers: using Claude from Ruby**

*What do I install?*
Run `gem install anthropic`, then put `require "anthropic"` in your program. That gives you the Anthropic Ruby SDK for the Claude API.

*Can I use the Agent SDK from Ruby?*
Not yet; it is unavailable for this language. What Ruby does have is a tool runner, reached at `client.beta.messages.tool_runner()`, which is a beta feature.

*My API key isn't limited to one workspace. Does my code change?*
Yes. Such a key must identify a workspace, so add `workspace_id: "wrkspc_..."` to each `create` call you make.

*Why does `block.text` raise `NoMethodError`?*
The `content` of a message mixes several kinds of object, such as TextBlock, ThinkingBlock and ToolUseBlock, and the method raises on entries that aren't TextBlocks. Filter on the type first, and remember that the type is a Symbol (`:text`, never `"text"`):

```ruby
message.content.each do |block|
  puts block.text if block.type == :text
end
```

*I signed in with `ant auth login`, and my script gets a 401 during a Claude Code session. Can the agent renew the sign-in itself?*
The gem (through at least 2.22.0) does not renew `ant` CLI sign-ins, and `ant models list` is the command that does. While Claude Code's Bash sandbox is on, though, the agent's own run has no way to save the new token, which may force you to sign in again. Type `! ant models list` at the prompt yourself.